Priya runs the platform team at a logistics company, and several internal apps share the same Claude API organization. Before approving a new batch job, she wants to see how much traffic the organization is allowed to send to the Messages API, and she would like a script to pull those limits for her.

The Claude API has an endpoint for this, called List Organization Rate Limits. It lists the Messages API rate limits for your organization, which are the ceilings Priya needs to plan around. The call uses the GET method on this path:

```
GET /v1/organizations/rate_limits
```

The path sits under `/v1/organizations`, and the limits it lists are the organization's. Priya adds the request to her planning script and compares the Messages API limits with the load she expects from the new job.